**Q: I'm new to the Compliance API. What is `ccr_agent_proxy_anthropic_oidc_token_exchanged`, and why do I never see it for our "direct" credentials?**

That activity type records the Claude Code agent proxy trading a minted identity token for short-lived credentials in your organization's own cloud. The agent proxy is the component that injects credentials into requests that Claude Code sessions send to approved external services.

The event exists only for exchange targets, such as "aws" and "gcp". A credential whose target is "direct" has no exchange step, so its absence from these events is expected. To list only these activities, filter by type:

```
GET /v1/compliance/activities?activity_types[]=ccr_agent_proxy_anthropic_oidc_token_exchanged
```